Before a first agent session, a developer should confirm three things. Authentication is needed, which Claude API credentials provide, as do credentials for a cloud platform offering the service. Each call must carry a beta header, since the header is required per request. And if the work will run in a cloud sandbox or a self-hosted one, the organization must be one without HIPAA readiness enabled. These three items are what the Claude Managed Agents beta requires for getting started.